A program that keeps its Claude model id in a Go `string` variable can hand that variable to a Claude API request as it is, without looking up a matching SDK constant. This works because the Go SDK's model type, `anthropic.Model`, is an alias for `string`, so the plain id is already a valid value for the `Model` field.

```go
model := "claude-sonnet-5-6"
params := anthropic.MessageNewParams{
    Model:     model,
    MaxTokens: 16000,
    Messages: []anthropic.MessageParam{
        anthropic.NewUserMessage(anthropic.NewTextBlock("Suggest a name for a cat.")),
    },
}
```